**Q: A friend says Claude Code beeps for her in screen reader mode when it's done, but mine is silent. When should it make a sound, and what's wrong on my end?**

In screen reader mode (Claude Code version 2.1.181 or later), the terminal bell, which is your terminal's alert sound, tells you when Claude needs you. It plays at three moments: when Claude finishes a reply, when a permission prompt appears, and when a long-running tool finishes. If you hear nothing, check the bell setting in your terminal application, since some terminals keep the alert sound off by default. Claude Code also has its own notification channel, which you can set by running `/config` and looking under notifications.